**Q: I've been looking at the permission items from the Anthropic Terraform provider, and it seems the fields under `resource` aren't the same for every item. Am I right that they depend on what sort of thing the permission covers?**

Yes. In the `anthropic_rbac_role_permissions` data source, which lists one RBAC Role's permissions, `items.resource` is a tagged union: the kind of resource determines which identifier fields are present. There are five kinds, namely `all_connectors`, `connector`, `connector_scope`, `connector_tool` and `organization`, and the schema lists each as a nested attribute of `items.resource`. A `connector` resource, for instance, has `connector_id`, whereas an `organization` resource has `organization_id`. The provider is in public beta, so breaking changes are possible.